A laundromat chain's help bot glues two policy snippets and the customer's question into one long string, separated by dashes. Nobody can tell afterwards which snippet an answer relied on.

In the Claude Messages API, a user message's `content` array can hold different block types side by side. Each snippet becomes its own `search_result` block with a separate `source`, `title`, `content` and citation setting, and the question follows as a `text` block:

```json
{"role": "user", "content": [
  {"type": "search_result", "source": "kb://refunds", "title": "Refunds",
   "content": [{"type": "text", "text": "Failed cycles are refunded to the card used."}],
   "citations": {"enabled": true}},
  {"type": "search_result", "source": "kb://hours", "title": "Hours",
   "content": [{"type": "text", "text": "The last wash starts at 9 pm."}],
   "citations": {"enabled": true}},
  {"type": "text", "text": "Based on these search results, how do refunds work and when is the last wash?"}
]}
```

In Python the setting is written `citations={"enabled": True}`. Both results must use the same value. Managed Agents does not accept this top-level form.